**Q: I'm seeing `span.outcome_evaluation_*` mentioned among the Claude Managed Agents event types. I'm new here. What produces those?**

They come from outcomes. An outcome in Managed Agents (a beta feature) is an iterate loop graded against a rubric, meaning a set of criteria for judging the agent's work.

Three parts are involved. Your client starts things by sending a `user.define_outcome` event to the session. A grader then evaluates the work the agent produces. The `span.outcome_evaluation_*` events you noticed are how that evaluation gets reported back.

Reach for an outcome when you can describe what a good result looks like and want the agent to iterate toward it. Outcomes fall under the `managed-agents-2026-04-01` beta header, which the SDK sets on session calls automatically.